How long you've had Claude open is something Claude records, but exporting your data won't give you that information. The record of time with Claude open is one of three items that data exports omit, alongside the list of chats a monthly recap used and your break reminder and quiet hours settings. Saved monthly recaps, the summaries of your usage found under Reflect on Free, Pro, Max, and Ultra plans, do come with the export.